**Snapshot exercise: Claude Platform as it stood on November 21, 2025**

Imagine a consultant sitting down on November 21, 2025 with four client requests. Work out each outcome, then compare it with the answer.

**1. A client opens console.anthropic.com.** The Console loaded. It had been renamed from Anthropic Console to Claude Console on September 16, 2025 and given the address platform.claude.com, but the older address was scheduled to stay in service until January 12, 2026. The automatic redirect to platform.claude.com was to begin after that.

**2. A client asks for the documentation address to put on a slide.** The right answer was platform.claude.com/docs, which had opened two days earlier, on November 19, beside the Claude Console. It was the second move of the year. Anthropic Docs at docs.anthropic.com had become Claude Docs at docs.claude.com on September 16, and docs.claude.com was now set to redirect to the new platform.

**3. A client that buys through Azure wants Claude models on its Azure bill.** That option was three days old. Claude in Microsoft Foundry launched on November 18, 2025, and it gave Azure customers Claude models with Azure billing and OAuth authentication.

**4. A client on Amazon Bedrock wants to send search result content blocks and asks which beta header enables them.** None was needed. As of that very day, November 21, search result content blocks were available on Amazon Bedrock with no beta header required.

Items 1 and 2 concern web addresses that people visit. Items 3 and 4 concern what a particular cloud platform offered, so each answer applies to the platform it names.